The breakdown-diagnosis skill in Claude for Manufacturing asks Claude to report honestly how much of a machine's history is usable. Many close-out notes, the text technicians leave on finished work orders, say nothing more than "Fixed." or "Repaired." or "OK now." Claude is told to state what fraction of the relevant history carried usable notes and to avoid reading a terse note into a pattern. The skill points to the plugin's shared file `absent-is-not-zero.md` for the principle that an empty note is not evidence of a simple repair.